A provisioning script that sets up new agents, builds environments for them and starts sessions is doing the kind of work that has the smaller request allowance. In Claude Managed Agents, a beta feature, those calls go to create endpoints, which are held to 300 requests per minute for each organization. That is the lower of the two endpoint limits; retrieving, listing and streaming are allowed 1,200 per minute. The script also remains subject to the organization's usage-tier rate limits and spend limits.